**Locale in Anthropic's Small Business plugin**

The Small Business plugin in Anthropic's knowledge-work-plugins repository on GitHub has a plugin-wide rule on currency, country and financial year, kept in `small-business/shared/currency-and-locale.md`. It applies to every skill that emits an amount, a date in prose, or a period such as "this quarter" or "year to date." Its premise is that the plugin is global: nothing it emits assumes US dollars, a calendar-year business or US tax law unless the business context says the business is in the US.

That business context is a stored block headed `## Business context`. The `smb-onboard` skill captures three locale fields in it, following the format in `skills/smb-onboard/reference/onboard-checklist.md`:

```
- **Country:** <ISO 3166 two-letter code, e.g. GB, AU, NZ, US, CA>
- **Currency:** <ISO 4217 code the business invoices in, e.g. GBP, AUD, USD>
- **Financial year end:** <day and month, e.g. 30 June, 31 March, 31 December>
```

The third field decides what period words mean. "This quarter," "year to date," "FYTD" and "last financial year" resolve against `Financial year end`, not the calendar year, unless the owner says calendar. A skill works out the financial-year dates once per run and reuses them. When a business whose year ends on 30 June asks for "Q1," it means July to September.

The rule has a boundary. It governs what a skill emits for a real business, not what a reference file shows as an illustration. The plugin's reference files carry hundreds of figures written like `USD 1,240`, which demonstrate shape and tone and may stay in USD. New examples may use any currency, and a mix across the plugin is considered fine and mildly preferable.